**Decision guide: does Cowork Session Fixer match the problem?**

Three questions help to decide whether Cowork Session Fixer, a plugin in the Claude marketplace, is relevant to a problem in Claude Cowork. The answers rest on what the plugin's marketplace listing says about it.

**1. What is the user reporting?**
The plugin includes a skill named `fix-stuck-session`, and the skill's description gives the reports that call for it. A user who says "session won't load", mentions an "RPC error" or sees "process already running" is describing a symptom on that list.

**2. Is it the bug that the plugin was made for?**
Both the plugin and its `fix-stuck-session` skill are described as fixing one named Claude Cowork bug, identified by the text "RPC error: process with name already running". The stated remedy concerns orphaned session processes, meaning leftover session processes: the plugin finds them and then clears them.

**3. Which operating system is in use?**
Windows and macOS are both covered, according to the listing.

**Applying the questions.** Suppose a macOS user of Claude Cowork says that a session won't load and quotes "RPC error: process with name already running". The complaint matches a phrase in the skill's description, the message is the bug that Cowork Session Fixer names, and macOS is one of its two stated platforms. A Windows user with the same report would match on all three questions as well.